During a code review, Anders sees a colleague's MCP server copy an identifier from an upstream ticketing tool straight into a header of each signed HTTP delivery. Some of those identifiers contain dots, and the team has no say over what the tool puts in them.

In the MCP Events extension (SEP-3415, created 2026-10-05), that header, `webhook-id`, is generated by the server and is separate from `eventId`, the identifier of the upstream event. A server-generated `webhook-id` is always header-safe and contains no `.`, so it cannot make the signed string ambiguous. An upstream-controlled `eventId` could. Anders should ask for the ticket identifier to stay in `eventId` and for the server to generate `webhook-id`. Off-the-shelf senders already work this way: webhook infrastructure such as Svix generates `webhook-id` itself.